A real-estate listing site has an identity provider that issues tokens valid for eight hours. Its description-writing service presents a freshly issued one to reach the Claude API and is turned away, although the token is hours from expiring.

Workload Identity Federation (WIF), which exchanges an identity provider's JWT for an Anthropic access token, caps the total lifetime of the incoming JWT. Anthropic computes that lifetime as `exp` minus `iat`, and it must not exceed the maximum configured for the federation issuer. The default maximum is 1 hour. Because the calculation uses the two claims, the time remaining on the token does not change the result: an eight-hour token always measures eight hours.

The team has two options. It can have the provider issue tokens whose `exp` is at most an hour after `iat`, or it can change the maximum, which is configurable for each issuer in the Claude Console.